**Q: Since Anthropic supports both ES256 and RS256, I've put both on my hand-written verifier's permanent allowlist. Any problem?**

Yes, narrow it. When you verify a Sign in with Claude (beta) ID token yourself, the header's `alg` value must be the algorithm your app is set to use. You'll find it as **ID token signing algorithm** on the app's **Settings** tab in the Claude Console. Reject a token that names any other algorithm. An app set to ES256, for instance, should refuse an RS256 token. There is one exception: during an algorithm switch, accept both ES256 and RS256, because a switch to RS256 takes effect within 2 minutes and an ID token might use either algorithm until then.